Three conditions stop Claude from searching for duplicates of a GitHub issue in the anthropics/claude-code repository. The issue may be closed. It may not need deduping, for instance because it is positive feedback or broad product feedback that lacks a specific solution. Or Claude may have already left a duplicates comment on it earlier. An agent checks for these cases, and a match on any one means Claude is told to go no further. This check is the first step of the dedupe command, `.claude/commands/dedupe.md`.